Confirming that the proxy has loaded a new server certificate takes a log check on Docker Compose. For an MCP tunnel in Claude Enterprise that is switching to a certificate authority (CA) that setup added, note when setup ran, then repeat `docker compose logs --since 1h mcp-proxy` in the deployment directory. Compare times, since only an entry written after setup counts. Allow 2 minutes before falling back to creating the proxy and tunnel client containers again. The entry you are looking for reads `TLS certificate reloaded`.